**The `tools` list of a Bedrock agent**

`tools` holds two toolset entries in the example agent returned by the beta Archive Agent endpoint for Claude Managed Agents on Amazon Bedrock. One has type `agent_toolset_20260401` and the other has type `mcp_toolset`. Each includes `configs` and a `default_config` with `enabled` and a `permission_policy`. The MCP entry also names its server:

```json
{
  "configs": [],
  "default_config": {
    "enabled": true,
    "permission_policy": {
      "type": "always_ask"
    }
  },
  "mcp_server_name": "example-mcp",
  "type": "mcp_toolset"
}
```